After telling Claude Code to combine all of his university lab's policies with `managedSourcesBehavior: "merge"`, Tomasz has been guessing whether it worked by trying forbidden commands one at a time. A direct check exists.

On the machine in question, he runs `/status` inside the Claude Code CLI in a terminal and reads the `Setting sources` line. When managed sources were combined, `Enterprise managed settings` appears with a list ending in `, merged`, such as `(remote + file, merged)`. That example means server-managed settings and the `managed-settings.json` file were both merged into the policy. This display requires Claude Code v2.1.242 or later.

Two caveats apply. A lower source can still supply `env` variables without appearing in the list. In the Claude Desktop Code tab, `/status` opens a card that doesn't show the `Setting sources` line, so Tomasz needs the terminal.